**Troubleshooting the evaluations in the Claude Cookbook contextual retrieval guide**

These entries apply to the Python code in "Enhancing RAG with contextual retrieval" (Claude Cookbook, September 13, 2024).

**The Elasticsearch index is gone after the hybrid evaluation.** That is intended. `evaluate_db_advanced`, which tests contextual embeddings combined with BM25, deletes `contextual_bm25_index` in its `finally` block and prints a line confirming the deletion:

```python
if es_bm25.es_client.indices.exists(index=es_bm25.index_name):
    es_bm25.es_client.indices.delete(index=es_bm25.index_name)
```

The next call to the function creates the index again.

**The reranking evaluation cannot reach Cohere.** `evaluate_db_rerank` depends on the `cohere` Python package and builds its client as follows:

```python
co = cohere.Client(os.getenv("COHERE_API_KEY"))
```

Check that the package is installed and that `COHERE_API_KEY` holds a Cohere API key in the environment where the code runs.

**Reranking results show no BM25 contribution.** The reranking example never uses BM25. For simplicity it draws candidates from contextual embeddings only, rather than from the full hybrid search.

**Queries became slower once reranking was added.** Extra latency is the stated price of reranking, at around 100-200ms for each query depending on how many candidates are scored.

**The improvement from reranking looks small.** A modest gain is what the guide expected. Pass@10, which checks for the correct chunks among the first 10 results, was expected to move from 92.34% with contextual embeddings alone to about 95%, an additional 2-3%. Seen from the failure side, that is a drop from 7.66% to about 5%, which can significantly improve the user experience in a production system.